**The wait call and cache lifetime**

The wait call is how Claude, using async tools on the Messages API, signals that it has nothing to do until a result arrives. Your application holds that call unanswered, and no request is open meanwhile. If the hold lasts longer than the prompt cache's lifetime, the cache is lost. To prevent this, take the request that Claude answered with the wait call and send it again before expiry with this setting:

```json
{ "max_tokens": 0 }
```

Some requests can't use `max_tokens: 0`, so confirm that yours qualifies under the prompt caching rules.